**A coworker paraphrased the comment error over chat and it matches neither quote I know. What should I ask them?**

Ask when the message showed up. What claude.ai displays on the Security posture page can vary in wording or language, so timing is a useful second clue alongside what the message says.

- **It appeared only after clicking Attest in the dialog box, with nothing on the attestation beforehand.** This is the message about a comment that the page no longer shows for your organization. Contact your Anthropic account team, and don't retry or clear first.
- **It was already on the attestation and in the dialog box, and Attest couldn't be clicked.** This is the message about a comment that couldn't be loaded. Reload the page and try again, without clearing.